Comparing usage for the same messages with and without a schema in `output_config.format` shows a few more input tokens on the schema version. Nothing is wrong with the request. The Claude API supplies Claude with instructions about the required format whenever structured outputs are used, and it does so automatically through an extra system prompt. The increase is slight, and those tokens are charged in the same manner as a system prompt that the developer wrote.